An attribute condition on a workload identity provider is not required by Google, and nothing checks that you set one. For a Claude Tag Google Cloud identity connection, omitting it is a security hole: every Claude Tag organization's tokens come from the same issuer, so agents of every other organization can authenticate to your pool. The condition on `assertion.sub`, the token's subject, is the subject check that every Claude Tag connection type needs.